**Deleting an RBAC group with the Claude API: do I pass the group's name or something else?**

You pass its ID. The Delete RBAC Group endpoint (beta, Claude Enterprise organizations only) has a single path parameter, `rbac_group_id`, a string holding the ID of the RBAC Group to delete. It goes at the end of the URL:

```
DELETE /v1/organizations/rbac_groups/{rbac_group_id}
```

An example ID is `rbac_group_012rppKaSVsmTo6NqRDXQXNF`, which gives the path `/v1/organizations/rbac_groups/rbac_group_012rppKaSVsmTo6NqRDXQXNF`. Keep in mind that a valid ID isn't enough for groups provisioned by an identity provider (source type `"scim"`), because those can't be deleted via the API while a directory is connected.